Appeal rights, policy references and specific reasons belong to a denied prior authorization request. Documentation requests and a submission deadline go with a pended one, and an approved request carries an authorization number, validity dates and limitations. This matching of content to outcome is how the prior-auth-review-skill, in Anthropic's anthropics/healthcare repository, defines the decision-specific content that its second subskill, Decision & Notification, produces.